**We started a Claude Managed Agents session with no spending cap and now want one. Also, on another session, could we lift the cap briefly and put it back?**

Neither is possible. In Claude Managed Agents (beta), a `budget` (the session's cost cap) can never be added after creation, so it has to be set when you call `POST /v1/sessions`. A capped run needs a new session created with a budget.

For the second session, you can remove the budget by sending `null` to UpdateSession (`POST /v1/sessions/{session_id}`):

```json
{"budget": null}
```

That removal is one-way, and the cap cannot be restored afterward. If you only need temporary headroom, raise the cap through UpdateSession and lower it later, keeping the new value above the list cost already consumed.